**Model list for Claude for Word over Amazon Bedrock**

*We deployed Claude for Word through Amazon Bedrock. I changed the model access settings for our Claude.ai organization, so the add-in's picker should follow them, right?*

No, those settings are not what drives the list in your setup. When Claude for Word, the Claude add-in for Microsoft Word, connects through Amazon Bedrock, Google Cloud Vertex AI, Microsoft Foundry, or an LLM gateway, the available models come from that platform and from your admin's configuration. They take the place of the Claude.ai model access settings. To change which models appear in the add-in, look at what the platform offers and how your admin configured the connection.